# Questions and Answers on ask-caisey.md

**What is this file?**
It is providers/cais/ask-caisey.md in the GitHub repository anthropics/claude-for-financial-advisors, home of Anthropic's Claude for Financial Advisors plugin. It applies when Claude performs a read of CAIS, meaning that it uses the `ask_caisey` tool to ask CAIS's assistant, CAISey, about a fund or about a client's alternative investments.

**Does it define the whole read?**
No. It handles question wording, thread placement and the treatment of answers only CAISey gives. The read's own instructions decide the rest, including which fields are filled, which status is returned and how the read quotes what CAISey does not hold.

**What does Claude ask before a meeting?**
The template for a held-away check begins as follows, with the subject in place of `{household}`:

> For {household}, how many alternative investment positions are held, and what is the total estimated value, with the as-of date of each figure? Are any capital calls upcoming, with amount and due date?

It then ends with the identity request, a fixed sentence asking CAISey to name the household it is answering about.

**What if only one holding matters?**
A separate template asks about the household's position in a named fund: the account, share class, commitment, called to date, unfunded commitment and NAV, each with its as-of date.

**Do all questions concern a household?**
Three do not. One covers a fund's redemption terms, namely how often it redeems or repurchases, the notice period, any gate or limit, and the next window with its notice deadline. Another asks which of the advisor's clients hold a fund. The last is educational, such as what an interval fund is and how its repurchase windows work. Each starts its own thread and carries no identity request.